Yuki committed a `.mcp.json` file to her mobile app's repository, pointing at the team's remote crash-report tool server. When she asks Claude in a channel to clone the repository and look at recent crashes, the server's tools aren't there.

Claude Tag doesn't load an `.mcp.json` that is checked into a repository Claude clones. The file is loaded when it is part of an attached plugin.

To declare the MCP server through that file, an admin adds a plugin whose `.mcp.json` points at the server URL, from the organization's library or skills repository, wherever the server should be available. The admin then adds a custom connector holding a credential for the server's host where the plugin applies.

If the server takes a sign-in or fixed headers, the **MCP Connector** credential type connects it without a plugin.